**Guardrails in the Claude for Legal plugins: what are they?**

The README of anthropics/claude-for-legal names four, and says they reflect the status of every output as a draft for attorney review. First, every citation carries source attribution. Second, the defaults are conservative on privilege and on subjective legal calls. Third, assumptions about jurisdiction are surfaced. Fourth, there are explicit gates before anything is filed, sent or relied on. According to the README, these guardrails sit alongside a lawyer's review and do not stand in for it, since a lawyer still verifies the work and takes professional responsibility for what goes out.